**Finding configuration issues in Claude Code**

To see configuration issues in Claude Code, run `/doctor` or use `--debug`. Looking under the logo at launch stopped being an option on June 19, 2026. On that date Claude Code 2.1.183 took away the text that used to appear there at startup, known as the "setup issues" line, and named those two routes for seeing the issues.